"Ask a Strategic Question" is Option 3 of the scientific-problem-selection skill in the bio-research plugin of Anthropic's anthropics/knowledge-work-plugins repository. After hearing a short version of the question, Claude is told to give a summary that notes the broader context and rephrases the question to highlight its crux. Claude next asks for two things: the setting, meaning whether the question is about a current or a future project, and a bit more detail about what the user is thinking.